Before a product can have its customers pay for Claude API usage from their own Claude organizations, its developer needs an OAuth app registered for that product. The requirement exists because this capability, Linked billing, is a feature of Claude Platform OAuth. Teams planning a launch around it should account for its prerelease status: Anthropic offers Claude Platform OAuth as a Beta Service that might not suit production use, and endpoints, parameters, and behavior are all open to change while the beta lasts.